**How Claude web search presents results**

Claude's web search does the work of finding and processing online material on the user's behalf. As Anthropic described the feature on March 20, 2025, when it launched with Claude 3.7 Sonnet, the user does not have to find search results personally. Claude processes the relevant sources and delivers them in a conversational format, as part of its reply.